**Troubleshooting: a mostly right RAG answer was graded incorrect**

*Symptom.* A retrieval augmented generation (RAG) system answers a question about the Anthropic API, the answer looks reasonable, and the judge model in the end-to-end evaluation still rejects it. Two rejections from the recorded run of the Claude Cookbook guide "Retrieval augmented generation" (July 2, 2024, with Claude 3 Haiku generating and Claude 3.5 Sonnet judging against a reference Correct Answer) show what to check.

*Cause 1: code written for another vendor's SDK.* One question asked how to specify the API key. The Anthropic API key can be supplied in two ways: through an environment variable, named `ANTHROPIC_API_KEY`, or directly when creating the SDK client. The generated answer stated both options, and its Python example was accurate. Its TypeScript example, however, was written in OpenAI's SDK syntax rather than Anthropic's. Claude 3.5 Sonnet judged that incorrect SDK usage could mislead developers and failed the answer.

Check: read each code sample separately, language by language, and confirm that it uses Anthropic's SDK.

*Cause 2: part of the reference is missing.* Another Correct Answer listed two ways to specify API parameters. The generated answer covered the first, adding arguments such as `max_tokens` after the prompt and model. It omitted the second, passing an API key for a specific cell with `api_key`, and described a simple prompt call in its place. Claude 3.5 Sonnet treated the omission as critical and marked the answer incorrect.

Check: count the items that the Correct Answer requires and confirm that each one appears in the generated text.